**Scoping a ticket: how much work sits on our side to get Claude's memory tool running?**

Plan for two pieces. The first is small: put the memory tool's entry in the `tools` array of your Claude API request.

```json
{"type": "memory_20250818", "name": "memory"}
```

The second is the real engineering. The memory tool is client-side, which means Claude only asks for file operations and your application carries them out, so you need a handler that covers each memory command. Budget time for path traversal protection in that handler: it must refuse any path that falls outside the `/memories` directory. The tool, which gives Claude files that persist between conversations, is available on all Claude 4 and later models.